Claude Cowork's built-in browser is a web browser that Claude operates itself inside the Claude desktop app. Anthropic announced it on August 26, 2026. When a Cowork task needs a website, the browser opens in the app's side panel, and Claude uses it to navigate webpages, read their contents, click, and type.